**The null value for `multiagent` in each SDK**

`multiagent` set to null in an agent update removes the entire block, which is the configuration that lets a Claude Managed Agents (beta) agent hand work to other agents. The JSON form is `"multiagent": null`, and each SDK writes it in its own way:

| SDK | Form |
| --- | --- |
| Python | `multiagent=None` |
| TypeScript | `multiagent: null` |
| Ruby | `multiagent: nil` |
| Java | `.multiagent(Optional.empty())` |
| C# | `Multiagent = null` |
| Go | `Multiagent: param.NullStruct[anthropic.BetaManagedAgentsMultiagentParamsUnion]()` |
| PHP | `requestOptions: ['extraBodyParams' => ['multiagent' => null]]` |
| Rust | `.multiagent(Nullable::Null)` |